"Do not allow user consent" is a Microsoft Entra setting relevant to organizations that use Claude's Microsoft 365 connector with work or school accounts. Choosing it keeps people in the tenant from approving other apps' access to the organization's Microsoft 365 data themselves. A Global Administrator selects it under Entra ID > Enterprise apps > Consent and permissions > User consent settings.